Six hand-picked examples are all that a knitting-pattern converter has for checking Claude's output. Its developer ran `/claude-api cost-optimize`, and the report's closing section lists an eval, meaning a scored test set, as a prerequisite. Lowering `effort` is on his shortlist, and that lever trades capability for cost, so it stays a proposal while it still needs an eval.

The cost-optimization workflow includes a minimal eval recipe in its validation step. He wants wider coverage of stitch notations and sizes, though. For a fuller eval than the minimal recipe, the command to run is:

```
/claude-api build-eval
```

Once that eval exists, the workflow's validation step can measure the shortlisted levers against it. He could also run `/claude-api hillclimb` with the goal "Cut cost per request" and let it search on its own.